**Q: Claude went silent after I gave it a task in Slack. I want to check on it, but I'm worried a ping will derail the work or spam my teammates.**

Claude Tag's status command avoids both problems:

```text
@Claude !status
```

It's meant for this moment, when Claude has gone quiet and you want to learn whether it's still on the task before following up or running `!restart`. Claude's answer is a short note that only you see, and it's never posted for others in the conversation. The check leaves work in progress uninterrupted and isn't counted as a new request. Send it with no extra words. It doesn't work in Slack Connect channels shared with another company.